Duvo is a plugin in the Claude marketplace, listed at claude.com/marketplace/plugins/duvo-mcp. Its one-line description reads "Create, monitor, and manage your Duvo automations." The listing page carries an "Add to Claude" link and a list of the tools that the plugin provides, so that this work on Duvo automations can be done from Claude.